Mei maintains the firewall and proxy rules at a publishing house. Model traffic from the Claude add-in in Word will now go through an in-house gateway to Vertex AI, and she wonders what the requests look like and whether the Google sign-in hosts can be closed.

With the manifest parameter `gcp_base_url` set, the Claude Office add-in keeps the Vertex AI request format and changes only the destination. Requests that went to `https://<region>-aiplatform.googleapis.com/v1/...` now go to:

```
<gcp_base_url>/projects/<project>/locations/<region>/publishers/anthropic/models/<model>:rawPredict
```

Streaming responses use `:streamRawPredict` in place of `:rawPredict`, so her gateway rules cover both endings.

Authentication does not move. Each user still signs in with Google, and sign-in and token refresh still go to `accounts.google.com` and `oauth2.googleapis.com`. Mei leaves those two hosts reachable and adds the gateway's domain.